How big is the pull request? A developer maintaining a Python service that summarizes city-council meeting minutes has been asked to estimate a move from the first-party Claude API to Claude Platform on AWS, the Anthropic-operated offering billed through AWS Marketplace.

It is confined to the connection layer. The platform serves the Claude API at `/v1/{endpoint}`, so request bodies and response handling stay as they are. Three things change:

- The base URL becomes `aws-external-anthropic.{region}.api.aws`.
- Authentication switches to AWS credentials (SigV4) or an API key generated in the AWS Console.
- Inference and resource requests carry the `anthropic-workspace-id` header.

The Anthropic SDK has a separate client class for this platform; in Python it is `AnthropicAWS`, which is in beta. The estimate should also include time to review the features the summarizer uses, because some platform features differ or aren't supported on Claude Platform on AWS.